A finance manager has to approve a link between a crypto payment and a vendor's bill, and long database numbers would tell him nothing. The tres-invoice-bill-matching skill in the TRES Finance plugin for Claude Code has Claude show a summary table before applying changes, with human-readable values only.

The table has five rows: Transaction, Invoice/Bill, Payment account, Align fiat, and Sync to ERP after match. The transaction appears as a truncated hash such as `0xabcd…1234` with its asset, amount and fiat value. The invoice or bill appears by number and customer or vendor name, and the deposit account appears by name, never by id. The internal IDs `subTxId`, `depositAccountId` and the database `entityId` are kept for the mutation payload. When Claude reports results afterwards, it is told again to use the truncated hash and the account name.